`client.messages.stream()` is the recommended remedy when the Anthropic TypeScript SDK throws an `AnthropicError` because a non-streaming Messages request has `max_tokens` above 21,333. Streaming doesn't force you to handle events: calling `finalMessage()` on the stream returns the complete message.

```typescript
// params holds max_tokens (above 21,333), messages and model
const stream = client.messages.stream(params);
const message = await stream.finalMessage();
console.log(message.content);
```

If your code should process the events itself, pass `stream: true` in the request instead.